# How to sign in to your organization from Claude Code

These steps are for developers whose organization manages Claude Code in the terminal and in VS Code from the Enterprise Admin Console. Follow them on each computer you use.

1. Install or update the `claude` command to 2.1.336 or later. In-app Google sign-in needs 2.1.340 or later, and in-app Workforce Identity or Entra ID sign-in needs 2.1.345 or later. If the update stops at an earlier version, switch to the latest release channel. Update the VS Code extension too if you use it.
2. Get credentials for your organization's provider as your administrator describes. On a cloud provider, `Could not load AWS credentials`, or the same message for Google Cloud or Azure, means that you have no working credentials for it.
3. Start the sign-in in your terminal:

   ```text
   claude auth login
   ```

4. In the browser, select your organization and click Authorize. If the browser shows a code, paste it into the terminal.
5. Read the terminal output. "Signed in to the organization" is the result you want. "Login successful." means that you picked another account, so run the command again.
6. Look for a second line, `The organization's settings won't apply on this computer`. It appears when the computer has its own Claude Code managed settings and therefore ignores the console. Send that message to your administrator.
7. Close any open Claude Code sessions, then run `claude`.
8. If **Managed settings require approval** appears, Claude Code wants your consent before it uses settings such as the gateway's address or the provider's base URL. Select **Yes, I trust these settings**. Declining makes Claude Code exit and ask again at the next start. Only interactive terminal sessions ask: `claude -p` and the VS Code extension use the settings immediately.